**Choosing a Zoom join-token field at compile time**

Versions of the Zoom Meeting SDK for Linux differ in which join parameter field holds the token: `app_privilege_token`, `onBehalfToken` or `userZAK`. The Meeting SDK Linux guide in the partner-built Zoom plugin for Claude resolves the difference with preprocessor branches that pick one field during compilation, in that order, with `userZAK` as the default. The branches test two developer-defined macros, `HAS_APP_PRIVILEGE_TOKEN` and `HAS_ON_BEHALF_TOKEN`.

```cpp
#ifdef HAS_APP_PRIVILEGE_TOKEN
    params.app_privilege_token = token;
#elif defined(HAS_ON_BEHALF_TOKEN)
    params.onBehalfToken = token;
#else
    params.userZAK = token;
#endif
```